**Q: What does Claude for Manufacturing write down about our ERP during onboarding, and what if I can't answer everything on the day?**

The ERP scope section of the plant profile is filled in at onboarding Step 1, following `erp-scope.md`. It records:

- the record types checked
- the plant's subsidiary, locations and parts
- where the part revision lives
- which cost field means what
- where production work orders come from
- which source wins when a connector and an export overlap
- how long an RFQ (request for quote) may wait

Any line you haven't answered yet says **not set** and is on the gaps list.